# Worked example: inspecting a telemetry destination through Google Cloud

An engineer whose organization uses Claude on Google Cloud (Anthropic managed) inherits a telemetry destination, the object that defines where the Claude API sends OpenTelemetry spans. She wants to know whether it is active and how its traces are set up, so she calls the beta organization endpoint Retrieve a Telemetry Destination.

On this platform the bearer token is a gcloud access token, generated inline, and the project name is part of the URL:

```bash
curl https://claude.googleapis.com/v1/projects/$ANTHROPIC_GOOGLE_CLOUD_PROJECT/locations/global/claudeOrganization/invoke/v1/organizations/telemetry_destinations/$DESTINATION_ID \
    -H 'anthropic-version: 2026-10-21' \
    -H "Authorization: Bearer $(gcloud auth application-default print-access-token)"
```

A 200 response has this shape, shown with placeholder values:

```json
{
  "id": "id",
  "created_at": "2019-12-27T18:11:19.117Z",
  "delivery_health": {
    "traces": {
      "last_error": "last_error",
      "last_error_at": "2019-12-27T18:11:19.117Z",
      "last_success_at": "2019-12-27T18:11:19.117Z"
    }
  },
  "display_name": "display_name",
  "endpoint_url": "endpoint_url",
  "header_names": [
    "string"
  ],
  "state": {
    "type": "enabled"
  },
  "traces": {
    "content_mode": "metadata_only",
    "enabled": true,
    "endpoint_url": "endpoint_url",
    "max_content_bytes": 0
  },
  "type": "telemetry_destination",
  "updated_at": "2019-12-27T18:11:19.117Z",
  "workspaces": {
    "type": "all"
  }
}
```

She reads `state` first, because the Claude API is able to disable a destination, and `{"type": "enabled"}` confirms that this one is active. Next she opens `traces`, which has its own `enabled` flag and `endpoint_url` alongside `content_mode` (`"metadata_only"` here) and `max_content_bytes`. Coverage appears in `workspaces`, where the type is `"all"`.

The remaining top-level fields complete the picture: `id`, `display_name`, and `type` identify the object, `created_at` and `updated_at` are timestamps, `endpoint_url` is a string, `header_names` is an array of strings, and `delivery_health` holds recent delivery results.